Technical documentation that has to arrive as one reply, and that may run past 128,000 tokens, needs a higher output cap than a batch request has by default. The same holds for a long chain of reasoning, a thorough extraction of data, a big code scaffold or a manuscript the size of a book. Claude Platform covers these cases, up to 300,000 tokens, on two conditions: the request goes through the Message Batches API, and the model has a batches ceiling in the output limits table. The feature is in beta and is called extended output.